**Q: I'm new to the Zoom Windows Meeting SDK. Who is allowed to make breakout rooms, and what do I call to make them?**

The meeting host receives the Creator role, exposed through the `IBOCreator` interface, and that role can create breakout rooms. The breakout rooms example in the Zoom plugin, part of Anthropic's knowledge-work-plugins repository, shows two ways to do it. `CreateBO` makes one room from a wide-string name. `CreateGroupBO` makes a batch of rooms from an `IList<const zchar_t*>*` of names. Each call returns a bool that reports success. In the code below, `creator` is the `IBOCreator*`, and the example stops with an error if that pointer is null.

```cpp
// Option A: Create single room
bool success = creator->CreateBO(L"Discussion Room 1");

// Option B: Batch create rooms
IList<const zchar_t*>* roomNames = /* your list of names */;
success = creator->CreateGroupBO(roomNames);
```